Green means On Track, yellow means At Risk and red means Off Track, and a report receives one of these as its Overall Status. Just before that rating comes an Executive Summary limited to 3-4 sentences, which covers key wins along with what is on track and what needs attention. Both conventions come from the output template of the status-report skill in Anthropic's Operations plugin.